Whoever picks up a tuned Claude-powered app needs two things explained: why the edits already made improve it, and what remains to attempt. A bare note that the system prompt was reworded fails the first need, because it gives no reason. The second is met with specific options, including ones too large for the agreed target, such as shifting the eval's judge model to `claude-sonnet-5-6`, sharpening the `summarize` tool description, or re-tuning the prompt for `effort=medium`. Both belong in the report that ends `/claude-api hillclimb`, the options under "What you'd try next".